**Who sends the token back?**

Someone has to return the token each time the Claude API pauses a long turn: either the SDK or your code. When your code takes the job, it enables the feature on the first call and keeps sending new requests, each holding the token from the latest paused response, until the turn is over. Handing the job to the SDK still leaves three things to verify yourself: credentials, any rules of your cloud platform, and your client's timeout. Both routes belong to the Resumable Messages beta.